**Q: I'm defining a table to store file metadata from the Claude Compliance API. Which fields come back from the file lookup?**

The Get file metadata endpoint, `GET /v1/compliance/apps/chats/files/{claude_file_id}`, returns nine fields:

- `id`: string
- `claude_chat_ids`: array of strings
- `created_at`: date-time string
- `filename`: string or null
- `md5`: string or null
- `message_ids`: array of strings
- `mime_type`: string or null
- `purview_sensitivity_labels`: Found, NotApplicable, Unreadable, NotChecked or null
- `size_bytes`: number or null

Plan nullable columns for `filename`, `md5`, `mime_type`, `purview_sensitivity_labels` and `size_bytes`. The two ID arrays can each hold several values, since one file can be referenced by multiple messages and across multiple chats. The file's content is not among the fields, and it is downloaded from the sibling `/content` endpoint.